**Q: Am I right that Chainguard re-tests what Mythos finds to confirm it's real?**

Yes. Chainguard replays every vulnerability finding in a fresh, isolated environment until it lands every time. Its Claude Marketplace listing files this step under "Reproducible findings" and says that it eliminates false positives and security noise, which is Chainguard's claim about the result. The step connects to the rest of the product: Mythos hunts for exploitable vulnerabilities in a live build of the application through Chainguard's harness, and Chainguard builds its custom remediation recommendations for the vulnerabilities that prove reproducible.